**Telemetry destinations and workspace rate-limit updates in the Admin API (C# SDK)**

Telemetry destinations were added to the Admin API in version 12.56.0 (2026-10-14) of the Anthropic C# SDK, and the same version added an endpoint for testing a telemetry destination. Workspace rate-limit updates were a separate Admin API addition, which came six days later in version 12.59.0 (2026-10-20).